Home energy audits run through a Python service that asks `claude-opus-5-6` to pull figures out of inspectors' write-ups. The address comes through fine, but the per-room temperatures are always `{}`, and every request succeeds.

```python
class Audit(BaseModel):
    address: str
    room_temps: dict[str, float]
```

This is a quiet trap in structured outputs on the Claude API. A `dict` names no keys, so the Python SDK sends it as an object with empty `properties`. The API accepts an object whose `properties` are empty or missing, but since `additionalProperties` must be `false` and no key is listed, `{}` is all Claude can return for it. A `z.record()` field in the TypeScript SDK meets the same fate.

Room names vary by house, so the field should become an array of items that each carry a `key` and a `value`. Known keys would call for a nested Pydantic model.